Finishing sooner overall is not always the whole story for a Claude API application. A candidate might trim the total time of a task and still leave the user waiting longer before anything appears. If the owner watches that earlier moment too, it needs a bound, and the bound defaults to today's value when none has been named. That bound is the worst acceptable value of the second wait, here the time to first visible output.